# Code review: a Claude Code settings file with four mistakes

A teammate submitted this `~/.claude/settings.json` for Claude Code and launches with `CLAUDE_AUTO_BACKGROUND_TASKS` set to `1`.

```json
{
  "env": {
    "CLAUDE_CONFIG_DIR": "~/.claude-work",
    "CLAUDE_CODE_WEBFETCH_CACHE_TTL_MS": "0",
    "CLAUDE_CODE_WORKER_CHECKIN_SCHEDULE": "10m,1h",
    "CLAUDE_CODE_WORKFLOW_MAX_CONCURRENT_AGENTS": "300"
  }
}
```

**`CLAUDE_CONFIG_DIR`.** This variable replaces the default `~/.claude` as the home of settings, session history, and plugins. No shell expands `~` in a settings file, so the path must be absolute. Keep the line in user settings, managed settings, or the shell, because project and local settings ignore it.

**`CLAUDE_CODE_WEBFETCH_CACHE_TTL_MS`.** The intent was to stop the WebFetch tool from caching pages, but `0` keeps the default of `900000` milliseconds (15 minutes), as does a decimal or other spelling. Choose a small positive number, then relaunch `claude`, since the value is read once per launch.

**`CLAUDE_CODE_WORKER_CHECKIN_SCHEDULE`.** On v2.1.283 or later, with `CLAUDE_AUTO_BACKGROUND_TASKS` at `1`, this spaces out the reminders asking Claude to check on background subagents still running. Units are not accepted: `10m,1h` reads as unset, which yields no reminders. Use comma-separated whole seconds between `1` and `86400`. Each is the wait before the next reminder, and the last repeats.

**`CLAUDE_CODE_WORKFLOW_MAX_CONCURRENT_AGENTS`.** The number of agents one workflow run executes at once (v2.1.269 or later) must be plain digits from `1` to `256`, so `300` keeps the default. Large values also cost memory, because each running agent's transcript is held in Claude Code's memory.

```json
{
  "env": {
    "CLAUDE_CONFIG_DIR": "/home/you/.claude-work",
    "CLAUDE_CODE_WEBFETCH_CACHE_TTL_MS": "1000",
    "CLAUDE_CODE_WORKER_CHECKIN_SCHEDULE": "600,3600",
    "CLAUDE_CODE_WORKFLOW_MAX_CONCURRENT_AGENTS": "24"
  }
}
```